**How do I find someone's user ID when I only know their email?**

*We have a few hundred people in our Anthropic organization. If I list with a small limit, I'm worried I'll miss the person.*

You won't miss them. In the Python SDK, the Admin API's member list returns an iterator that fetches further pages as you loop, and `limit` sets only how many members each page holds. Every user object has `id`, `email` and `role`, so compare on the email:

```python
for user in client.beta.organization.users.list(limit=10):
    if user.email == "user@example.com":
        print(f"{user.id}: {user.email} ({user.role})")
```

The `ant` CLI differs: on `ant beta:organization:users list --limit 10`, the flag caps the results.